A car wash chain serves its equipment-status tools to claude.ai from three places: two Kubernetes clusters and a Linux host, all on one Claude Enterprise MCP tunnel. After a change, a manager asked Claude about a jammed conveyor and got an answer. The developer found a matching `request completed` line on only one cluster and wonders whether he can sign off.

He can't yet. When an MCP tunnel runs on several clusters or hosts, read the log of `mcp-proxy`, the tunnel stack's proxy, on each one. Have the member repeat the tool call until every cluster and host shows a new line. Check within 2 minutes of each call, find the connector's hostname in `request_host`, and look for `status` `200` or `202`.

The exception is a procedure that names the install to test. In that case, he reads the log of the named install.